An engineering director has been asking developers in standups roughly how much of their work goes through Claude Code. She would prefer figures per person.

With a Claude Enterprise plan and an API key holding the `read:analytics` scope, she can call the List User Activity endpoint and read `claude_code_metrics.core_metrics` in each row. It contains `commit_count` (commits made via Claude Code), `pull_request_count` (pull requests created), `lines_of_code.added_count` and `lines_of_code.removed_count`, `distinct_session_count` and `artifacts_created_count`.

To rank developers by commits over a month:

```
GET /v1/organizations/analytics/users?starting_date=2027-01-01&ending_date=2027-02-01&order_by=claude_code_metrics.core_metrics.commit_count
```

When `order_by` names a metric, the sort defaults to descending, so the heaviest users appear first. Numbers typically lag by a day and may be revised by a few percent afterward.